Speed and cost complaints about Claude responses can tempt a developer to remove thinking, Claude's reasoning step, entirely. Two facts argue for a gentler first move. Many models refuse to run with thinking off, and on those that allow it through the Messages API, an occasional difficult request gets no reasoning. The better first step trims time and cost while leaving Claude free to think on the rare hard case, and that step is lowering effort.